`claude_science_managed_network_allowlist_enabled` is an update type that the Claude Compliance API includes in the `updates` array of a `ClaudeOrganizationSettingsUpdated` activity (`GET /v1/compliance/activities`). It records a change to the setting that puts the network allowlist for the standalone Claude Science desktop app under the organization's management, instead of each member managing their own. Its `current_value` and `previous_value` are boolean or null.

```json
{
  "type": "claude_science_managed_network_allowlist_enabled",
  "current_value": true,
  "previous_value": false
}
```